**How to delete a Claude Tag Bundle Domain with curl (beta)**

These steps call Delete Bundle Domain, a beta method of the Claude API. A Bundle Domain belongs to a Claude Tag Bundle and allows or blocks requests.

1. Put the Bundle's identifier in the shell variable `BUNDLE_ID`. This value fills the `bundle_id` path parameter, a string that begins with `capp_`.
2. Put the Bundle Domain's identifier in `DOMAIN_ID`. It fills `domain_id`, a string that begins with `apr_`.
3. Set `ANTHROPIC_API_KEY` to your API key, which the command sends as a bearer token.
4. Send the request:

```bash
curl https://api.anthropic.com/v1/organizations/claude_tag/bundles/$BUNDLE_ID/domains/$DOMAIN_ID \
    -X DELETE \
    -H 'anthropic-version: 2026-10-21' \
    -H 'anthropic-beta: experimental-claude-tag-2026-10-21' \
    -H "Authorization: Bearer $ANTHROPIC_API_KEY"
```

Two of the headers in that command are optional for this method. `anthropic-version` is a string, set here to `2026-10-21`. `anthropic-beta` is an array of AnthropicBeta values, and the command sends one of them, `experimental-claude-tag-2026-10-21`.

5. Check the reply. Success is HTTP status 200 with a `BetaClaudeTagDeletedBundleDomain` object, which confirms that a Bundle Domain was deleted. Look for `"type": "bundle_domain_deleted"` in the JSON body. The other field, `bundle_domain_id`, is a string carrying the identifier that the removed Bundle Domain had, so you can record exactly which entry the call took away.